**`bashOutputMaxChars`**

`bashOutputMaxChars` is a Claude Code setting for the number of characters Claude receives inline from a valid Bash result, such as a command that exits 0. The maximum is 128,000, compared with roughly 30,000 by default. It helps with a verbose build or a full test-suite log.

```json
{
  "bashOutputMaxChars": 100000
}
```

When the `BASH_MAX_OUTPUT_LENGTH` environment variable is also set, `bashOutputMaxChars` overrides it.